Updating the Claude Desktop policy isn't the whole job when a fleet moves from a cloud provider to Claude Enterprise, because a second set of settings is stored elsewhere. On a Windows computer, the places to look include `C:\Program Files\ClaudeCode\`, which can hold `managed-settings.json` and a `managed-settings.d` folder, and the registry key `HKLM\SOFTWARE\Policies\ClaudeCode`, which can hold a `Settings` value. What these locations carry is Claude Code's managed settings, which are kept apart from Claude Desktop's configuration and need their own review during the migration.